**My cleanup step strips empty messages from the local transcript. One threaded turn stopped before any block finished and I decided to abandon it. Fine to strip that one?**

Leave it in. When a request on a Claude API message thread enables Resumable Messages (beta), a turn can end without a single complete block. If you then choose not to resume that turn, your copy of the conversation should still contain its `assistant` message, with empty `content`.

Add an exception to the cleanup step for this case. It applies when both conditions hold: the turn ended with no complete block, and you aren't going to resume it. This local copy matters because the thread's server storage expires long before the resumption token does.